**Q: If I let the Adspirer Social Ads plugin build a campaign, it goes live and starts spending right away, doesn't it?**

It doesn't. New campaigns built with Adspirer Social Ads, Adspirer's plugin for Claude, are created paused, and every spend change needs your approval. What it can build depends on the platform. On Meta, the plugin builds image, video, carousel and Advantage+ catalog campaigns. On TikTok, it builds video campaigns. A carousel campaign created on Meta and a video campaign created on TikTok both start out in the paused state.